**Q: To stop a run in the re:Invent 2025 long-horizon coding agent demo, I need the session ID from the GitHub issue, correct?**

Correct. In the archived `riv2025-long-horizon-coding-agent-demo` repository, a running agent session is stopped with a Makefile target that takes a `SESSION_ID` value, and that ID comes from a comment on the GitHub issue:

```bash
make stop-session SESSION_ID=<session-id-from-issue-comment>
```

The project's CLAUDE.md also shows a command for reading an issue's comments from the terminal, which prints the first 200 characters of each one. Replace `ISSUE_NUM` with the number of the issue that triggered the run:

```bash
gh api repos/KBB99/riv2025-long-horizon-coding-agent-demo/issues/ISSUE_NUM/comments --jq '.[].body[:200]'
```